**Why a domain allowed for personal environments stays unreachable**

A host can work from Claude Code cloud sessions in a developer's personal environment and still be unreachable from a session that a team runs in its common environment. In organizations with the unified HIPAA configuration applied, this is expected: domains allowed for personal environments don't carry over. The fix is for an Owner to allow the domain inside the environment the team uses, because a shared environment has to be given its domains separately.